A developer named Tomasz maintains a desktop assistant that connects to many Model Context Protocol (MCP) servers. He asked one server to alert him about both tool changes and prompt changes, yet no prompt alert ever arrives, and he suspects a bug in his stream handling.

Under MCP 2026-07-28, the answer is in the server's `notifications/subscriptions/acknowledged` message, which confirms a `subscriptions/listen` subscription. Its `notifications` field does not echo the request. It holds the subset of requested notification types that the server agreed to honor, and it includes only types the server actually supports. If the client requested `promptsListChanged` from a server that has no prompts, that type is omitted from the set.

Tomasz compares what he requested with the acknowledged `notifications` value. He finds `toolsListChanged` there and `promptsListChanged` missing, which means that this server did not agree to send prompt changes.